A developer runs a customer-support chat for an airline on Claude Opus 5.5. Long rebooking conversations outgrow their budget, so her code deletes and rewrites old turns before each request. Afterwards the model's earlier reasoning is dropped, or the request fails.

Opus 5.5 has preserved thinking: each `thinking` block is signed against the system prompt, tools and messages before it, and the Claude API checks that record when the transcript comes back. Her rewriting is an edit. The preferred way to shorten the conversation is server-side compaction or context editing, since the check compares the conversation as she sent it and the API's own threshold compaction and context editing never count as edits.

After a threshold compaction block, the check on `messages` restarts. The `system` prompt and `tools` stay checked, so she still sends both unchanged across that boundary.